**When your own code must validate Claude Fable 5.2's tool input**

Most applications moving to Claude Fable 5.2 can rely on `strict: true` tools or JSON outputs for schema-valid results. Some cannot, and their code has to check each tool input itself. For them the request keeps `tool_choice` at `{type: "auto"}`, carries an explicit instruction to use the tool, and omits `strict`. This applies to organizations with customer-managed encryption keys, where Claude Fable 5.2 offers neither strict tool use nor JSON outputs.